`index.jsonl` is a file that Claude Code maintains when `OTEL_LOG_RAW_API_BODIES` is set to `file:<dir>`, the mode that writes raw Anthropic Messages API bodies to disk. Claude Code appends one line to it for each response it logs, in the same directory as the untruncated `.request.json` and `.response.json` files. The line holds no message content, although the body files beside it can contain the full conversation history.

```bash
export CLAUDE_CODE_ENABLE_TELEMETRY=1
export OTEL_LOG_RAW_API_BODIES=file:/var/log/claude-bodies
```

The variable works in the shell, user settings, or managed settings, and Claude Code ignores it in project and local settings.